Writing tests for a stage-play analysis tool, a developer simulates a refused connection during token renewal. One test leaves the theater's account usable and another freezes it, although the simulated failure is identical.

Both results are correct for Anthropic's Python refresh sample for Linked billing (Claude Platform OAuth, in beta). The sample marks the stored tokens as on hold before sending, and what follows depends on which request failed.

On the first request, the refresh token was never sent, so the hold comes off and the exception is re-raised:

```python
except (httpx2.ConnectError, httpx2.ConnectTimeout):
    # The refresh token never left this process, so take the hold off.
    save_tokens(connection_id, tokens)
    raise
```

You can send that refresh again later. A second request exists only because the first might have worked. If it can't connect, the hold stays and the sample raises `RefreshOnHoldError`, which means that the token must not be sent again.